**Side by side: channel objects and workspace objects in the Claude Tag API**

Two object types represent Slack resources in the Claude Tag API, which is in beta (header `experimental-claude-tag-2026-10-21`) for Claude Enterprise organizations only. Both share one set of fields: IDs, settings and their sources, and the times of setup and last change. They differ in these details:

| | Channel | Workspace |
| --- | --- | --- |
| `type` in JSON | `slack_channel` | `slack_workspace` |
| Contents of `slack` | `workspace_id` and `channel_id` | `workspace_id` only |
| ID prefix in this API | `slch_` | `slws_` |
| Read endpoint | Get Slack Channel | Get Slack Workspace |

The values under `slack` are Slack's own IDs. The prefixed IDs belong to the Claude Tag API, and you get them from a lookup, which is a list request filtered by Slack's IDs. In the Python SDK, a workspace read passes the `slws_` ID to `retrieve`:

```python
client = anthropic.Anthropic()

workspace = client.beta.organization.claude_tag.slack_workspaces.retrieve(
    "slws_011CZkZnWa7xPc3uJfZe5LgT"
)

print(workspace.settings.instructions)
```

The two types also differ in how they become set up, that is, how Claude Tag comes to hold a settings record for them. A channel is set up by a person in claude.ai, by Claude's first use in it, or by a Set Up Slack Channel call with Slack's workspace and channel IDs. A workspace is set up when an organization owner connects it. If you own a workspace that still lacks a record, Claude's first use in it creates one, and so does your first Set Up Slack Channel request for one of its channels. No other endpoint sets up a workspace, and none removes one.